**Q: Output format of the Cookbook's generated test cases? JSON?**

Not JSON. The meta-prompt in the Claude Cookbook's synthetic test data notebook, meaning the instructions that ask Claude to write a test case for your prompt template, calls for tagged text. The test case is a `<variables>` block with one tagged block per variable, and each variable's full, complete value sits inside its own tags. For a template whose variables are `animal` and `topic`, a test case is shaped like this:

```
<variables>
<animal>
cat
</animal>
<topic>
movement patterns
</topic>
</variables>
```

The tag names match the variable names from the template's `{{...}}` placeholders. Both the with-examples and no-examples versions of the meta-prompt request this format.